**Someone said "self-hosted" is the exception to the Zero Data Retention rule for Claude Managed Agents. Self-hosted what, precisely?**

The exception is self-hosted Claude Managed Agents under Legacy ZDR. That term means the whole Managed Agents service running on your own infrastructure, where you store the conversation history, sandbox state, and outputs yourself. It is a different option from a self-hosted sandbox, which is an environment setting for where sessions run.

Outside that exception, Claude Managed Agents (in beta) is not currently eligible for Zero Data Retention (ZDR). Sessions are stateful resources that keep their data server-side, and transcripts persist until you delete them. The exception concerns ZDR only: Managed Agents is not eligible for HIPAA across all of its sub-features.